A literature review tool will have Claude read blog posts, software manuals and academic papers from links that researchers supply. Before launch, its developer must forecast token usage, and the draft estimate treats every link as the same size.

With the web fetch tool, which retrieves full content from webpages and PDF documents, usage varies widely by content. Typical figures are:

| Content | Size | Approximate tokens |
| --- | --- | --- |
| Average webpage | 10 kB | 2,500 |
| Large documentation page | 100 kB | 25,000 |
| Research paper PDF | 500 kB | 125,000 |

By these figures, one research paper uses about as many tokens as 50 average webpages. The numbers drive the forecast because web fetch has no additional charge on the Claude API: only standard token costs apply to fetched content that enters the conversation context. The developer should estimate the mix of content types and use the tool's `max_content_tokens` parameter to set limits that match the budget.